# Troubleshooting an LLM judge in a Claude eval

An LLM judge is a second model that grades answers in an eval, and its decision on one answer is a verdict. The entries below refer to Claude Academy's Meridian example, in which Claude models extract a top risk from project reports.

**Valid answers lose credit for their wording.** Check whether the expected answer is in the judge's prompt. The Meridian eval omits it and has the judge decide from the report, so a different phrasing of the same risk isn't penalized. Don't discard the expected answer, since hand grading relies on it as the record of what is right.

**You can't tell whether the judge is right.** Review needs saved material. Every model's answer to every case belongs in a file, with each verdict stored beside its answer. Grade a handful by hand and compare, before trusting the judge with free text. It should agree closely with human experts.

**Your grades and the verdicts differ.** Revise the rubric, the written rules for what counts as correct and incorrect. It should be detailed and clear, so sharpen it where the disagreements fall and run the judge again.

**One model keeps failing in the same way.** Read the judge's explanations, which can name the kind of mistake, then look at the prompt under test. In the demo recorded in August 2026, Claude Haiku 4.5 reported a reassuring routine note as a top risk when `null` was right. The extraction prompt had given no instruction for reports that name no risk.